**Q: I'm pretty new to all this and just got handed testing for our agent product. If I watch Anthropic's "Evals for AI Agents" webinar, what would I actually come away knowing?**

Anthropic lists three lessons for the webinar, where "evals" means evaluations. First, it explains why single-turn evals miss most of what goes wrong in an AI agent, which takes several steps before a customer sees output, and what to measure instead. Second, it covers how to build a first eval set from real production failures. Third, it teaches how to decide quickly whether a new model release is worth adopting for your product. The session is available on demand on claude.com and comes from Anthropic's Applied AI team.